**`/upgrade` and Claude Pro support in Claude Code**

`/upgrade` is a Claude Code slash command that was added for smoother switching to Claude Max plans. It shipped in version 1.0.11 on June 4, 2025. The same release widened access to the product: from that version, Claude Code could also be used with a Claude Pro subscription.

```
/upgrade
```